**Can I use our Claude Enterprise organization instructions to enforce lower usage? What would I even write?**

You can use them to steer usage, but not to enforce it. Organization instructions are soft steering that can shape Claude's output; they are not a hard limit. Their advantage is timing: they reach members inside the conversation, at the moment cost is incurred, instead of sitting in a document someone would have to go find. Three instructions that can help with consumption are to give the short version of an answer unless the member asks for more, to work from the files the task needs rather than everything attached, and to reserve the highest effort for work that needs it. For an actual ceiling in Claude Enterprise, use spend caps.